Eleven units left in stock, a campaign that sells out in two days, and disappointment for everyone the campaign reached: this illustrative case shows what goes wrong when a nearly sold-out product is promoted. The safeguard is to compare each candidate against inventory on hand before it joins the list of products to push. Anthropic's Small Business plugin writes this rule into its content-strategy skill, which tells Claude: "Cross-check stock before anything goes on the push list."